For a Claude support chatbot to feel smooth and interactive, the reply can flow from the server to the customer's client in real time. The place to provide this is the HTTP service that wraps the chatbot code, built for example with Flask or FastAPI. That service can carry out the server-to-client streaming with Server-Sent Events, abbreviated SSE.